Before a pipeline can pull recorded activities from Claude Platform's Compliance API, its credential needs the right permission. That credential may be an Admin API key or a Compliance Access Key, and the requirement is identical for both. For requests to the Activity Feed, whether they poll by time window or follow a cursor, the required scope is named `read:compliance_activities`.